Content that a Java program already holds in memory, such as the bytes of a string, can be uploaded as a file to the Claude API. The Anthropic Java SDK takes it through a `MultipartField` typed with `InputStream`, so the byte array is first wrapped in a `java.io.ByteArrayInputStream`. Below, the text `content` is uploaded as `document.txt` with the type `text/plain`.

```java
import com.anthropic.core.MultipartField;
import com.anthropic.models.files.FileMetadata;
import com.anthropic.models.files.FileUploadParams;
import java.io.ByteArrayInputStream;
import java.io.InputStream;

FileUploadParams params = FileUploadParams.builder()
    .file(MultipartField.<InputStream>builder()
        .value(new ByteArrayInputStream("content".getBytes()))
        .filename("document.txt")
        .contentType("text/plain")
        .build())
    .build();

FileMetadata fileMetadata = client.files().upload(params);
```